A wedding photographer wants to send three things to Google Drive: a 2 MB replacement for an existing preview image, a 1 MB contract that needs a name and a folder, and a 900 MB video over unreliable hotel Wi-Fi. Each suits a different `uploadType` mode of the Google Drive API v3, as described by the google-drive-api skill in Anthropic's claude-tag-plugins repository. All three use the upload host `https://www.googleapis.com/upload/drive/v3/files`.

- `media` handles up to 5 MB of content with no metadata, sent by `POST` or `PATCH` with the file's `Content-Type` and a raw body. It fits the preview.
- `multipart` handles up to 5 MB, with metadata and content in one call as `multipart/related` or `-F` form parts. Part 1 is JSON metadata and part 2 is content. It fits the contract.
- `resumable` is for files over 5 MB or when network reliability matters. It fits the video.